**Two questions to ask before appending a user message**

Predicting a cache hit in a Claude API conversation that uses both thinking and prompt caching takes two checks. First, does the new user message hold nothing but tool results? If so, the cache stays valid. If it holds anything else, such as typed text, ask whether the model keeps prior thinking blocks, the blocks containing Claude's reasoning. That behavior, preserving thinking blocks by default, belongs to Claude Haiku 5.5, every Claude Fable and Claude Mythos model, Opus models from Claude Opus 4.5 on, and Sonnet models from Claude Sonnet 4.6 on. Other models invalidate the cache.